"How the Claude Code team uses Artifacts" is an article on claude.com written by Kevin Martin and dated December 16, 2026. It starts from the observation that some artifacts (things Claude makes for a user, such as documents or dashboards) serve a purpose for only a short time, while others become lasting tools a team returns to. The article explains how the Claude Code team tells these two kinds apart and how it keeps the lasting ones up to date.